Ramón leads a mobile team. During code review he keeps learning that a teammate ran Claude Code in the mode that bypasses permissions and ended up with changes nobody expected. Posting reminders in the team chat has not changed the habit.

Claude Code has a setting for turning that mode off. The mode is called bypassPermissions mode, and the key is `permissions.disableBypassPermissionsMode`, one of the permission settings grouped under `permissions`.

It can go in any of the four settings files:

- User: `~/.claude/settings.json`
- Project: `.claude/settings.json`
- Local: `.claude/settings.local.json`
- Managed: the settings an organization deploys

Ramón adds the key to the app's project file, `.claude/settings.json`. An administrator who wanted bypassPermissions mode off for the organization would place the same key in managed settings, and a single developer could set it in their user file.